**The `version` string doesn't have to increase**

The `version` string in `version.json` triggers updates for a plugin in `org-plugins/`, the system-wide folder where administrators place organization plugins for Claude Desktop on 3P. The new string doesn't need to be higher than the old one. When an administrator updates the plugin's files and changes the value, users get the change at their next launch even if the number went down, for example from `1.2.3` to `1.2.2`.

```json
{"version": "1.2.2"}
```